**Worked example: can my organization obtain my Claude conversations?**

Dana's employer has added her to its Claude Enterprise plan. Enterprise is one of the two Claude for Work plans, the other being Team, and the reasoning below holds for both. She has uploaded a few documents and held several long conversations with Claude, and she wants to know who can get at that material.

*Who manages the account?* Her employer has designated a Primary Owner. That person manages Dana's Work account and all the data associated with it.

*What can that person obtain?* Through a data export, the Primary Owner can request access to Dana's user data. The export may include her conversations with Claude, her uploaded files, and her usage patterns. The answer to her question is yes: both the chats and the documents could appear in one.

*Does Anthropic's Privacy Policy change the answer?* Dana finds the Privacy Policy and the Consumer Terms of Service and wonders whether they cover her. For use of a Claude for Work plan where Anthropic acts as data processor, they do not apply. What the Privacy Policy explains is Anthropic's collection, use, and sharing of personal information when Anthropic is a data controller in providing Claude services to her organization.

*What governs her use, then?* The agreement between Anthropic and her employer does. To learn its details, Dana contacts the Primary Owner.

*Where do further questions go?* For anything else about data privacy in her Work account, she is encouraged to reach out to her organization's account owner or owners.